**Q: I just installed the Claude desktop app and I'd like the buttons and menus in German. Where's the switch? I've been poking around for ten minutes.**

A: Start at the lower left corner of the window, where your profile icon sits. The steps are the same in the Claude desktop app and in Claude on the web:

1. Click the profile icon.
2. Open the "Language" section.
3. Select the language you want, German in your case.

The interface changes to German on its own once you've chosen. This sets the display language only. Voice mode, where Claude listens and speaks aloud, keeps a separate language setting under Settings > General, at Voice > Language.